A receiver that sits at a non-public IP address cannot take webhooks from Claude Managed Agents (beta). Deliveries go only to an HTTPS URL on port 443 whose hostname can be resolved publicly. Imagine that a DNS change points your hostname at a non-public address. The next time Anthropic connects, it turns the endpoint off at once, without waiting for a run of failures. You can recognize this case by the `disabled_reason`, which is `auto-disabled: endpoint URL resolved to an invalid address`.